The `lead-triage` skill in Anthropic's Small Business plugin, published in the GitHub repository anthropics/knowledge-work-plugins, scores inbound HubSpot leads and offers to write follow-up emails for the ones a business owner selects. Among its approval gates, the rules limiting what Claude may do on its own, is this instruction: "Never send an email." Claude is told to produce drafts only. The owner then sends each follow-up from their own inbox.